Feedback is meant to arrive after every single question in a practice session run through the law-student plugin of Anthropic's claude-for-legal GitHub repository. Claude is directed to present one question, explain what makes the answer right or wrong, and flag the body of rules where jurisdictions diverge, before moving to the next. These directions form step 5 of the plugin's `session` skill.